`npm install @anthropic-ai/sdk` brings the Anthropic SDK into a TypeScript project, ready for work with Claude Managed Agents (beta). Python and Ruby use the shorter package name `anthropic`, and PHP uses `anthropic-ai/sdk`. The PHP command names a second package, so Guzzle 7 arrives in the same step.

```bash
# TypeScript
npm install @anthropic-ai/sdk
# Python
pip install anthropic
# Ruby
bundle add anthropic
# PHP
composer require "anthropic-ai/sdk" "guzzlehttp/guzzle:^7"
```